After turning on a smoother display in Claude Code, Hannah, a data analyst, notices that dragging across text no longer behaves the way her terminal normally does, and the mouse wheel now moves through the chat itself.

This comes from fullscreen rendering, a research-preview mode of the Claude Code CLI. It captures mouse events and handles them inside Claude Code. The terminal's native click-and-drag selection gives way to in-app selection, which copies the text automatically when she releases the mouse button, and the wheel scrolls the conversation.

Hannah does not have to return to the classic renderer if this gets in her way. Mouse capture can be turned off on its own, and the flicker-free rendering stays in place when she does that.